**`type`, `account_id` and `region`**

These three keys appear in the `provider_config` object sent when registering an Amazon S3 bucket as External Storage for Enterprise Frontier Safeguards (EFS, in beta). For S3, `type` is `aws`. `account_id` is the 12-digit ID of the AWS account that owns the bucket. `region` is the AWS region the bucket is in, and it must be one that Anthropic supports. Activating the bucket fails when the bucket turns out to be in a region other than the one given.

```json
{"type": "aws", "account_id": "111122223333", "bucket_name": "acme-claude-retention", "region": "us-east-1"}
```